The underlying session of a dream is where the dream's pipeline runs. Dreams are research-preview jobs in Claude Managed Agents that reorganize a memory store using past transcripts. Once a dream is `running`, its `session_id` field points at this session, and streaming the session's events shows in real time what the dream is reading and writing. When the dream reaches a terminal state, the session is archived, not deleted, so its transcript remains available.